**Stop reasons: what an async tool loop has to check**

A stop reason tells an application why a Claude Messages API response ended. In a loop for async tools, meaning tools whose slow work runs in the background and reports later, some stop reasons end the loop early. `refusal` is one and `max_tokens` is another, and these two are examples, not the full set. Code that matches only those values can miss other early endings. The loop has to do this handling itself: the SDK's tool runner doesn't support async tools, so the application calls the Messages API directly, on a model that supports async tools.